Kenji is about to write a regular expression to dig an identifier out of the reply text that follows each item his Claude agent adds to its checklist. He suspects there is a cleaner route.

The Python Agent SDK already delivers the value as structured data. The `UserMessage` that carries the result of a `TaskCreate` call (the tool Claude uses to add a todo) has a `tool_use_result` field. In Python it is a plain dict shaped `{"task": {"id": ..., "subject": ..., "description": ...}}`, and the new task's ID is `task["id"]`.

```python
task = (message.tool_use_result or {}).get("task") or {}
if task.get("id"):
    print(task["id"])
```

The field sits on the message, not on the `ToolResultBlock`, so Kenji pairs the block with its call by `tool_use_id`. His session needs the task-tracking tools: default on Claude Opus 4.7, Claude Sonnet 4.6, Claude Haiku 4.5 and earlier models, opt-in on the rest.